A developer at a bicycle repair chain gives Claude a parts lookup function. To get some reasoning first, he makes a separate request asking for a plan, then pastes that plan into a second request that can call the function.

The Claude Messages API accepts both in one request. Adaptive thinking, where Claude reasons before acting and may skip it when the next step is obvious, is set with the `thinking` parameter next to `tools`. In Python with claude-opus-5-6:

```python
response = client.messages.create(
    model="claude-opus-5-6",
    max_tokens=16000,
    thinking={"type": "adaptive", "display": "summarized"},
    system=SYSTEM,
    tools=[get_record],
    messages=messages,
)
```

Here `client` is `anthropic.Anthropic()`, `SYSTEM` is the system prompt string, `get_record` is the tool definition, and `messages` is the conversation list. A single response can then hold a thinking block, a text note and the tool call.